**Q: For local development I'd like the Anthropic PHP SDK to hand back a canned reply and never touch the network. Possible without swapping out the client?**

Yes, with middleware, which is code the SDK runs around each HTTP request. Every middleware receives the request and a closure named `$next`. That closure runs the remaining middleware and sends the request, so if you return a response without calling it, neither happens:

```php
use Psr\Http\Message\RequestInterface;
use Psr\Http\Message\ResponseInterface;

// $cannedResponse is a ResponseInterface you prepared earlier
$stub = fn (RequestInterface $request, \Closure $next): ResponseInterface => $cannedResponse;

$client = new Client(requestOptions: ['middleware' => [$stub]]);
```

Serving a cached response uses the same technique. To let a request through to the Claude API as usual, call `$next` once and return its result: `return $next($request);`.